**Rulebook sections S0 and S4 and the API-surface verdict**

S0 and S4 are the rulebook sections behind the row 14 verdict in the run1-toml difference report, from Anthropic's code-migration-kit-with-claude-code. S0 maps one class to one class. S4 requires exact names and bans renames beyond case convention. Applied to the TypeScript ports of toml 0.10.2's encoder, they favored Translation A, which followed the rulebook and kept the API surface intact. The report ruled "rulebook right" for this migration's purpose, since grep-parity and scenario reuse depend on the surface. It granted that the scratch baseline, Translation B, had the better greenfield TypeScript design, an improvement S0 explicitly forbids.